**Q: When Anthropic launched the prompt improver, it was open to everyone using the Console and not just a select group, correct?**

Correct. At the announcement on October 14, 2024, Anthropic said that the prompt improver was available to all users in the Anthropic Console, its developer console. The same availability applied to the two features announced with it. One was example management, which lets users handle a prompt's examples in a structured format in the Workbench. The other was ideal outputs, an optional column in the Evaluations tab that helps users grade model outputs on a 5-point scale. The prompt improver itself has Claude automatically refine existing prompts.